**`user_profile_id` can be null in grouped usage results**

`user_profile_id` identifies the customer profile behind each row when Usage and Cost Analytics API results are grouped by it, as apps on Linked billing do (Claude Platform OAuth, a Beta Service). When the value is null, the row gathers two kinds of usage. One is usage that named no profile. The other is usage metered outside requests, of which code execution container time is an example.